**Sorting a target list by prior contact**

A deal team coordinator has eight candidate companies on her screen and must tell the partners which ones are fresh, which ones the firm already knows, and which ones it once declined.

The `deal-sourcing` skill in Anthropic's anthropics/financial-services repository (private-equity plugin) produces this sorting as the output of its CRM check, the step that looks through Gmail and Slack for earlier contact. Each target company gets one of three labels:

- **"New"** means no prior contact.
- **"Existing"** means prior correspondence was found, and Claude is told to summarize it.
- **"Previously Passed"** is used if there is evidence of a prior pass.

The labels feed the next step. In the skill's example flow, Claude checks Gmail and Slack for each shortlisted company, drafts personalized outreach emails for the ones marked "New", and presents those drafts for the user's review before sending.